**Q: I'm writing a cleanup script for self-hosted Claude Managed Agents. Some sessions use a memory store. Is calling delete enough?**

Deleting directly can lose data. Any memory changes that the sandbox hasn't saved at that point are gone for good. With your client pointed at your own server, have the script give the sandbox time to save:

1. Wait until the session's status isn't `running`. Otherwise, your server can refuse to archive it.
2. Copy out any `/workspace` files that you need, since archiving removes the volume.
3. Archive the session.
4. Wait 2 minutes.
5. Delete the session.

Use this order every time you delete a session that uses a memory store.